An engineering manager, Sofia, wants a chart of each team member's daily Claude spending. Her workaround sends one request per day and stitches the answers together.

On her Claude Enterprise plan, the legacy `GET /v1/organizations/analytics/user_cost_report` endpoint (scope `read:analytics`) can split the range itself through the optional `bucket_width` parameter, which takes `1d`, `1h` or `1m`:

```
GET /v1/organizations/analytics/user_cost_report?starting_at=2026-04-01T00:00:00Z&ending_at=2026-04-15T00:00:00Z&bucket_width=1d
```

Each user then gets one row per time bucket in which they had usage, and every row has its own `starting_at` and `ending_at` filled in. Three rules come with it. Setting `bucket_width` makes `ending_at` required. The time bucket counts toward `limit`, so one page can hold several rows for the same person. And with `bucket_width=1m`, the requested range may cover no more than 24 hours.